Rosalind administers her company's Claude organization, and a manager has asked her what one particular team workspace in claude.ai is set up to do: its name, its instructions, who made it and how many conversations it holds. She needs a single record about that one project.

The Claude Compliance API has an endpoint for this, called "Get project details". She sends `GET /v1/compliance/apps/projects/{project_id}`, replacing `{project_id}` with the ID of the project in question. The response describes that one project in detail, with fields such as `name`, `description`, `instructions`, `chats_count`, `attachments_count`, `is_private`, `created_at` and `user` (the creator). The ID she puts in the path is the one that the Compliance API's projects list endpoint returns, for example `claude_proj_abc123`.